**Our admin says single sign-on is ready on our self-hosted Claude Managed Agents server and told me to "just log in." What do I actually type?**

Change to the top directory of the extracted archive and run the `login` command with your server's URL in place of the example one:

```bash
./cma-server-admin login https://cma.example.com
```

A browser opens on your identity provider's sign-in page. After that, the command writes a profile for the `ant` CLI named `cma-server`. If your administrator registered a redirect URI other than `http://127.0.0.1/callback`, add the matching flag to the command, for example `-listen localhost:0` for Microsoft Entra ID.

One step remains before you use `ant`: set `ANTHROPIC_BASE_URL` in your terminal to the same server URL.